# How to diagnose a Claude API linked billing error that has no error code

Many errors in linked billing, the Claude Platform OAuth beta feature for billing a customer's Claude organization, carry a specific code such as `user_profile_required`. Others give only a status and a general type. For those, compare the request with the checks below.

**For a 400 `invalid_request_error`:**

1. Read the `anthropic-user-profile-id` header. If the value is malformed or belongs to no user profile in your organization, replace it with the customer's user profile ID.
2. See whether the request sends `billing_policy`. If so, confirm that the `user-profiles-billing-2026-10-01` beta header is present, and add it when it isn't. Only requests that send `billing_policy` need this header.
3. Examine each field of `billing_policy`, and correct any that is absent or invalid.
4. Look for billable code execution features. A request that uses them while billing a customer is refused. Resend it as your app's operator service account, with your organization paying.

**For an `errored` Message Batches result with `invalid_request_error`:** check whether that batch request bills a customer. Batch requests can't do so, and the request has to be sent billed to you.

**For a 403 `permission_error`:** one cause to check is how your own organization pays for Claude. If Anthropic doesn't bill it directly, Anthropic can't bill customers on its behalf. Use an organization that pays Anthropic directly for customer billing.

The fixes that say to bill yourself don't work for an organization that Anthropic has limited to billing customers, because it can't pay for requests.